**Why is there no Prompt suggestions toggle in my Claude Code `/config`?**

*My coworker has it. I connect through our company's Claude apps gateway and can't find the option anywhere.*

Your connection explains it. Prompt suggestions are the proposed next prompts that Claude Code can place in the input box after Claude responds. In interactive mode, Claude Code keeps them off by default and hides the **Prompt suggestions** toggle in `/config` whenever the session doesn't fetch feature flags. Sessions through a Claude apps gateway fall in that group, and so do sessions on a third-party provider.

One other case produces the same result. In the first session after you install or upgrade Claude Code, the flags may not have arrived yet, and such a session also has suggestions off with the toggle hidden.